**Worked example: piloting a plugin in an enterprise with linked organizations**

An enterprise runs three linked Claude Enterprise organizations. Its platform team has created a plugin through the Plugins API in the engineering organization and wants a small group of testers to try it first.

*Starting state.* The first build is already the served version, yet nobody has the plugin. No one ever set a default on the marketplace, so the plugin inherited `not_available`. Serving a version does not change that.

*Choosing a key.* The team's existing Enterprise Admin API key was created in a different linked organization. That rules it out for the writes, because `write:plugins` acts only on the organization where its key was created. The team could create one key in the engineering organization with both `read:rbac_groups` and `write:plugins`, or add a second key created there just for the `write:plugins` steps. It picks the single key.

*Opening the pilot.* `GET /v1/organizations/rbac_groups`, which needs `read:rbac_groups`, returns the testers' group ID, prefixed `rbac_group_`. The team gives the group the value `auto_install` through:

```http
POST /v1/organizations/plugins/{plugin_id}/installation_settings/{target}
```

with the group ID as `{target}`. The organization-wide value is still `not_available`, so the testers alone get the plugin.

*Closing the pilot.* The team first sets the organization-wide value, then sends `DELETE` to the same path with the group ID. The delete is necessary because a group's setting replaces the organization-wide value for its members and does not add to it. Had the group been left with `available`, the testers would have stayed on `available` whatever the organization-wide value said. With the group setting gone, they follow the organization again.